No existing chats or artifacts were lost when Claude's sidebar Artifacts row was replaced on Free, Pro, Max, and Ultra plans on the web and Claude Desktop. The changelog entry of December 14, 2026 told users, "Your existing chats and artifacts are all still there." To reach them, a user looks in the sidebar between the Projects row and the Scheduled row and opens the entry labeled Your library.